**I put `(?i)` at the front of my pattern in a Claude Code plugin eval grader. That makes it ignore case, right?**

No. The `regex` grader in `claude plugin eval` doesn't support inline `(?i)`. Case-insensitivity goes in the `flags` option:

```yaml
---
type: regex
pattern: "deprecated"
flags: i
match: not_contains
target: last_message
---
```

This grader type has four options: `pattern`, `flags`, `match` and `target`. The `pattern` is a JavaScript regex, and the grader passes when it is found in the target, which is the text being examined (`last_message`, Claude's final response, is the default). The `match` option changes the pass condition. With `match: not_contains`, as above, the pattern must be absent. With `match: "count:N"`, there must be exactly N matches, so `match: "count:2"` demands two.